**Q: I thought prompt caching on Claude meant tagging content blocks one by one. Do I still have to do that in the Python SDK?**

Tagging blocks is optional. The recommended approach is automatic caching: pass `cache_control={"type": "ephemeral"}` as a top-level argument to `client.messages.create()`. The last cacheable block in the request is then cached for you, and no individual content block needs an annotation.

```python
import anthropic

client = anthropic.Anthropic()
response = client.messages.create(
    model="claude-opus-5-6",
    max_tokens=16000,
    cache_control={"type": "ephemeral"},
    system="You are an expert on this large document...",
    messages=[{"role": "user", "content": "Summarize the key points"}]
)
```

Per-block `cache_control` is still available in the Claude API as manual cache control, for cases where you want fine-grained control over which blocks are marked.